It is Friday afternoon and Kenji, a front-end developer at a digital agency, realizes he forgot to record Tuesday's work, entered Wednesday's hours twice, and still has to hand in his week. His agency tracks hours in Productive. The Productive connector for Claude handles time tracking: it can log, update and delete time entries, start and stop timers, and manage timesheet submissions. Kenji can ask Claude to log Tuesday's hours against the right project, delete the duplicate Wednesday entry, and take care of the timesheet submission. On Monday he can have Claude start a timer when he begins a task and stop it when he is done, all from the chat and against his own Productive account.